**Q: How do I tell the daily-brief agent which Slack channels and repos to watch, and what does it look at on GitHub?**

List them under Sources in the preferences file. The daily-brief quickstart in anthropics/claude-quickstarts runs a scheduled Claude Managed Agents agent, and its example file identifies Slack channels by channel ID, with the name in parentheses:

```markdown
- `C0123456789` (#example-support)
- `C0234567891` (#example-escalations)
```

One condition applies: the bot must be a member of each channel listed. GitHub repositories get their own list, where the placeholder is `example-org/example-repo`. In those repositories the agent reads open pull requests on which the reader, meaning the person the brief is written for, is a requested reviewer or the author.